**Which API do vaults actually belong to, and where can I reach it? Hoping at least one platform has it out of beta.**

Vaults, which hold per-user credentials for third-party services, are used through the Managed Agents API. Three platforms offer it:

- Claude API
- Claude Platform on AWS
- Claude Models on Google Cloud (Anthropic managed)

None of them has it out of beta. The status is beta on all three, and on each it covers all models, so neither the platform nor the model you choose changes the maturity level. Requests need the `managed-agents-2026-04-01` beta header.